Each Monday, a dental-supply wholesaler's developer copies a secret by hand into the order-email drafting service so that it can call Claude. The service already proves who it is to its neighbors with credentials from SPIRE, the open-source reference implementation of the SPIFFE workload identity standard, and the developer wants those credentials to replace the ritual.

Workload Identity Federation (WIF) with SPIFFE fits. The workload fetches a JWT-SVID, a signed JSON Web Token that carries its SPIFFE identity, and presents it to Anthropic's token-exchange endpoint to authenticate to the Claude API.

The format of the credential matters. WIF accepts JWT-SVIDs only and does not accept X.509-SVIDs. If the drafting service has used nothing but X.509-SVIDs so far, the developer must first make JWT-SVIDs available to it, requested with the audience `https://api.anthropic.com`.